Targeted (judgmental) selection in the `audit-support` skill of Anthropic's finance plugin follows three steps: identify items with specific risk characteristics, select the items that match, and document the rationale for each selection. The skill lists six such characteristics:

- a high dollar amount, above a defined threshold
- unusual or non-standard transactions
- period-end transactions, which carry cut-off risk
- related-party transactions
- manual or override transactions
- new vendor or customer transactions